After a dependency bump, the build for a theatre's seat-allocation service turns red. The failing line is the one that ties each Claude run to an exact revision of the booking assistant, and the compiler no longer recognises a field that worked the week before.

The cause is a name that differs between Anthropic Go SDK releases. In Claude Managed Agents, a session (one run) selects a specific version of an agent (the stored assistant definition) through a field of `anthropic.BetaSessionNewParamsAgentUnion`. Go SDK 2.16.0 and earlier call it `OfBetaManagedAgentsAgents`, ending in an "s". Releases after 2.16.0 use the singular `OfBetaManagedAgentsAgent`:

```go
Agent: anthropic.BetaSessionNewParamsAgentUnion{
    OfBetaManagedAgentsAgent: &anthropic.BetaManagedAgentsAgentParams{
        ID:      savedAgentID,
        Version: anthropic.Int(savedVersion),
    },
},
```

Here `savedAgentID` and `savedVersion` are values the service stored earlier. The theatre's code moved past 2.16.0, so the plural field has to become singular. A project still on 2.16.0 or older keeps the plural name.